**Extra entries in the monitoring dashboard after an upgrade**

After a dependency update, an on-call operator notices that each Claude call from her team's Go service shows up twice in the dashboard: once from the team's own instrumentation and once from somewhere new.

The new entries come from the Anthropic Go SDK. Version 1.81.0 (2026-10-14) added native OpenTelemetry tracing: when an app registers a global tracer provider, the SDK creates spans (timed steps in a trace) with it, and requests get trace context headers from the global propagator.

There are two ways to disable this. A developer can pass `option.WithoutOpenTelemetry()` to the client in Go code. The operator, who would rather not edit code, can set an environment variable for the service:

```
ANTHROPIC_OPEN_TELEMETRY=false
```

Either one is enough to turn the SDK's tracing off.